Developers who want video chat in an app without constructing the whole interface themselves can use ready-made video components that run on Zoom Video SDK. That pre-built, low-code option is called the Video SDK UI Toolkit. Claude's partner-built Zoom plugin, found in the GitHub repository anthropics/knowledge-work-plugins, documents it in the file `references/ui-toolkit.md` under its `video-sdk` skill.